**Q: The road trip planner has no login. What stops arbitrary requests from hitting its API routes?**

The gate is `src/proxy.ts`. In the road trip planner quickstart from `anthropics/claude-quickstarts`, a Next.js chat on a Claude Managed Agent session, that file checks every `/api/*` route with two conditions:

- The `Host` header must be loopback or listed in `ALLOWED_HOSTS`.
- The `Origin` header must match `Host`.

The check matters because these routes spend the server's credentials and there is no login in front of them. It also shapes where new code goes: the quickstart's CLAUDE.md says a new route belongs under `/api/` so that it stays behind this gate.